**What's the syntax for replacing a default header, client-wide versus one call? Using `anthropic` for Python.**

The Anthropic Python SDK has one argument for each scope. `default_headers` goes to the `Anthropic(...)` constructor and applies to all requests from that client. `extra_headers` goes to a single method call. Here both replace `anthropic-version`, a header that the SDK otherwise sets automatically:

```python
from anthropic import Anthropic

# Every request from this client
client = Anthropic(
    default_headers={"anthropic-version": "My-Custom-Value"},
)

# One request only
client.messages.with_raw_response.create(
    max_tokens=1024,
    messages=[{"role": "user", "content": "Name three rivers."}],
    model="claude-opus-5-6",
    extra_headers={"anthropic-version": "My-Custom-Value"},
)
```

The narrower form is no safer than the broad one. With either, overriding a default header might produce incorrect types and other unexpected or undefined behavior in the SDK.